# How to Find the Repository and Documentation for an Official MCP SDK

The Model Context Protocol (MCP) has official SDKs in ten languages, and their addresses follow a regular pattern.

**Step 1: Confirm that your language is covered.** The ten are C#, Go, Java, Kotlin, PHP, Python, Ruby, Rust, Swift and TypeScript.

**Step 2: Build the repository address.** All the repositories belong to the `modelcontextprotocol` organization on GitHub and are named for the language plus `-sdk`. C# is spelled `csharp`.

**Step 3: Build the documentation address.** Put the language's prefix in front of `.sdk.modelcontextprotocol.io`. TypeScript and Python use short prefixes.

| Language | Repository under github.com/modelcontextprotocol/ | Documentation site |
| :- | :- | :- |
| TypeScript | `typescript-sdk` | ts.sdk.modelcontextprotocol.io |
| Python | `python-sdk` | py.sdk.modelcontextprotocol.io |
| C# | `csharp-sdk` | csharp.sdk.modelcontextprotocol.io |
| Go | `go-sdk` | go.sdk.modelcontextprotocol.io |
| Rust | `rust-sdk` | rust.sdk.modelcontextprotocol.io |
| Ruby | `ruby-sdk` | ruby.sdk.modelcontextprotocol.io |
| Swift | `swift-sdk` | none listed; use the repository |
| Java | `java-sdk` | java.sdk.modelcontextprotocol.io |
| PHP | `php-sdk` | php.sdk.modelcontextprotocol.io |
| Kotlin | `kotlin-sdk` | kotlin.sdk.modelcontextprotocol.io |

**Step 4: Read the pages for your own language.** The SDK page for a language holds its installation instructions, documentation and examples. Each SDK is written to the idioms and best practices of its language, so a Go developer should learn from the Go SDK's examples instead of translating Python examples line by line.